Oskar builds a cycling app whose tests call a paid weather service. To let Claude run those tests remotely, he has been thinking of pasting the key into a file in the workspace, and he dislikes the idea.

Network secrets in Claude Code cloud sessions fit this need. Oskar adds the key to his cloud environment, the saved configuration that controls a session's network access, environment variables, and setup scripts. In an Anthropic-hosted environment, the key is stored outside the sandbox. It gets attached to matching requests only after those requests have left the session, so he has no reason to put it in a workspace file. The feature has one boundary: a self-hosted environment, which runs on an organization's own infrastructure, doesn't have network secrets.